**Comparison: what gets recorded where under openshell-policy**

The openshell-policy reference in anthropics/claude-quickstarts runs Claude Managed Agents tools in NVIDIA OpenShell sandboxes and keeps a record of proofs, decisions and policy changes. Different events end up in different places, and some end up nowhere.

| Event | Where it is recorded |
|---|---|
| A tool call | The Managed Agents session's event stream, as `agent.tool_use` with `evaluated_permission` |
| A sandbox's network decision | The gateway's stream, read by the audit collector |
| `openshell rule approve` at the gateway | A grant written by `grow`, with `approved_by: gateway` |
| `openshell policy update` at the gateway | Not recorded, since there is no proposal |
| Bytes after a WebSocket upgrade | No further decisions are logged |

Tool calls are not kept by the reference itself, so an auditor goes to the session's event stream for them.

The collector depends on the gateway's stream because of a finding on OpenShell 0.1.2's docker driver. With `ocsf_json_enabled`, no OCSF JSON file appeared: neither the supervisor, whose root is read-only, nor the workload was able to create `/var/log/openshell-ocsf.*.log`.

Both gateway commands take effect at once and skip the proof against the ceiling, the signed upper limit on an agent's network access. The difference between them is only in the record. For either one, `verify-sandbox` checks the whole resulting policy at the session's next work item.

The last row belongs to a wider limit. Once a connection upgrades to WebSocket, OpenShell relays it uninspected. A proof establishes that a policy remains within a boundary and does not address what the agent does with permitted requests, so their query strings, headers and bodies are outside it too.